The `cold-start-interview` skill in the privacy-legal plugin of Anthropic's claude-for-legal repository asks where the user practices. The choices are solo or small firm (no hierarchy), midsize or large firm, in-house, government/legal aid/clinic, or a practice that fits none of these. The answer feeds the escalation matrix that every skill uses and reshapes some questions about DPA (data processing agreement) authority. Claude records it in the practice profile, the plugin's `CLAUDE.md` configuration file, under the `## Who we are` heading with this label:

```
**Practice setting:**
```